**Design note: production OpenTelemetry tracing for a service that calls the Claude API**

*Scope.* The service uses the Claude Python SDK, which emits OpenTelemetry spans in-process, and a Console telemetry destination, through which the Claude API delivers its server-side spans. Both are beta, and API spans are available on the Claude API only.

*Trace roots.* Every unit of work opens one span of ours: an HTTP request handler, a queue message, a cron run. SDK calls are made inside that span, so the SDK's spans and the API's spans both end up beneath the operation responsible for them.

*Export path.* The SDK has no exporter settings and emits into the provider we register. We use `BatchSpanProcessor(OTLPSpanExporter())` rather than `SimpleSpanProcessor` and point it at an OpenTelemetry Collector, so application code holds no vendor credentials:

```
export OTEL_EXPORTER_OTLP_ENDPOINT="http://localhost:4318"
export OTEL_SERVICE_NAME="ticket-service"
```

API spans never pass through our process. For them, an organization admin registers one destination per backend under Settings > Telemetry destinations.

*Content.* The SDK's `content_mode` stays on `metadata_only` until our data policy says otherwise. The destination has a separate Content mode field (Metadata only or Full content) that the SDK setting does not affect.

*Volume.* Our sampler governs API spans as well as our own. A dropped trace sends `traceparent` with the sampled bit off, and the API then emits no spans for that request.

*Alerts.* Two conditions trigger an alert: a span with `ERROR` status, and `anthropic.message.stop_reason=max_tokens`. Stream and event-stream spans with `UNSET` status are expected and raise nothing.